**Chain 1 of Claude for Manufacturing, gate by gate**

A chain in the Claude for Manufacturing plugin is a numbered run of steps, and a gate is a step where the run waits for a person. The plugin's `shared/approval-gates.md` tells a chain to stop at each gate and to report the gate and step in the chain's own numbering. Asked where sign-off is needed, it lists every gate with its step and never gives a bare count. Chain 1 has four gates, in this order.

**Step 4, Gate 1: questions.** The pause reads like this: "Paused at Gate 1, step 4. The questions are drafted for you to send. Nothing downstream runs until the customer answers." Work that depends on the far side of a gate is not drafted early, so no customer quote is written while its questions are open.

**Step 5, Gate 2: bid/no-bid.**

**Step 8, Gate 3: the design.** The skill `rfq-to-quote` has built an internal model of the customer's part from the drawing and drafted a geometry estimate from it. The estimator confirms it here, before any hour is derived. A line without a model, a repeat part for example, goes through the same gate on its operation list and tolerance reading.

**Step 11, Gate 4: release.** The hours, derived only after the Gate 3 yes, are shown here with their basis. The price also belongs to Gate 4, and the Gate 3 yes covers neither.

Two things fall outside this forward order. A later drawing revision re-runs the design step and returns to Gate 3, since it counts as a different part until someone has looked. Cost-down ideas that the model produced stay internal and are never offered to the customer through any gate.